**Q: I keep seeing `ctx: Context` in tool signatures for the MCP Python SDK. What is it for, does it have to be called `ctx`, and does Claude need to pass something in for it?**

The parameter gives a tool a way to send progress updates, which are short messages that say how far along the tool is. Import the type like this:

```python
from mcp.server.mcpserver import Context
```

The name is up to you, so `ctx` can be changed, but the type must be `Context`. Claude doesn't have to supply the value, because the SDK fills it in. In a signature such as `async def install_on_tablets(version: str, ctx: Context) -> str:`, the SDK provides `ctx`, and the tool then calls `await ctx.report_progress(...)` on it whenever part of the work is finished.